Storing "weekly" in a saved report definition records text and nothing more; no report is woken up on a Monday as a result. The reason is that no scheduler exists in Anthropic's Small Business plugin, even though nine of its skills offer recurrence and `/report-pack` tells the owner a schedule has been saved. The plugin's own chain-seams guide, `shared/chain-seams.md`, points out this gap.